**Reference card: tool and output toggles in the computer-use-best-practices demo**

Settings for this macOS computer-use demo, part of Anthropic's claude-quickstarts repository, are fields of the `Config` dataclass in `constants.py`. Any field can be overridden in a TOML file or with a `CU_<FIELD_NAME>` environment variable. Six of them decide which tools Claude receives, what the terminal shows and which models can be selected.

| Field | Default | Effect |
|---|---|---|
| `enable_computer_use_tools` | `true` | Supplies `computer`, `computer_batch` and `open_application`, which control the screen through pyautogui. |
| `enable_browser_use_tools` | `true` | Supplies `browser` and `browser_batch`, which drive headless Playwright. |
| `enable_editor_tool` | `true` | Supplies `editor` with view, create, str_replace and insert. |
| `enable_advisor_tool` | `false` | Turns on a server-side advisor. |
| `print_usage` | `true` | Prints a `[usage]` line every turn. |
| `extra_models` | `()` | Adds model IDs that `--model` accepts. |

The first two toggles cannot both be off; at least one of the computer and browser tool groups must stay enabled.

The `editor` tool is confined to the scratch directory of the current run, a workspace it shares with bash and python. Enabling it also adds TODO.md guidance to the system prompt.

With the advisor enabled, the executor model (the one carrying out the task) can consult a second model in the middle of generation. That model is set by `advisor_model` and is Opus by default.

The `[usage]` line reports token counts and cache efficiency. The `extra_models` field exists for older or beta models that are missing from the built-in enum. A TOML file can set it alongside the advisor:

```toml
enable_advisor_tool = true
extra_models = ["some-beta-model"]
```